An extraction schema with a sometimes-missing `notes` field can lose that field on Claude Fable 5.2 if it sits ahead of required fields. Developers who want `notes` to remain optional should move it below the required properties. Those who would rather have it always present mark all properties as required and let `notes` be `null` when the input has nothing, spending one of the 16 union-type parameters that a request may hold. Both choices address the property ordering behavior of structured outputs on Claude 5.5 and earlier models and Claude Mythos Preview.